A successful response can hide lost thinking. When an application on Claude Opus 5.5 or another model with preserved thinking asks the Claude API to drop mismatched blocks (`prefix_mismatch_behavior: "drop_block"`, beta header `thinking-binding-controls-2026-08-01`), requests go through even though a condition for kept thinking was broken. To notice this after compaction, compare each reported `path` with the positions of the turns you kept: a match means that turn's thinking did not stay valid. The reports sit in the response's `input_transformations` array, one for each dropped block, labeled `reason: "prefix_binding_mismatch"`.